**Q: Fetching Zoom's product catalog should be a simple `GET /commerce/catalog`, shouldn't it?**

No, the catalog is retrieved with POST. The Commerce reference in the partner-built Zoom plugin (anthropics/knowledge-work-plugins) lists `POST /commerce/catalog`, operation ID `getOffers`, as the call that gets the Zoom Product Catalog for a Zoom Partner. The other two operations in the Product Catalog tag of the Zoom Commerce API do use GET. `GET /commerce/catalog/{offerId}` (`getOfferDetail`) gets the details for a Zoom product or offer, and `GET /commerce/pricebooks` (`downloadPricebook`) gets the pricebook in a downloadable file. All three paths are relative to `https://api.zoom.us/v2`.